**Which side of the sandbox does the agent process go on?**

When isolating a Claude Code or Agent SDK deployment, the agent process goes on the inside. That answer is the same for all four technologies: sandbox runtime, containers, gVisor, and VMs. The controls an operator configures work by restricting what the agent can get to from in there. The enclosure that holds Claude Code or the Agent SDK application, whether it takes the form of a sandbox, a container, or a VM, is the isolation boundary.